Demand from employees came first, and the company-wide rollout came later. Dozens of staff members, with the Marketing team standing out, had taken up Claude for their own productivity ahead of that rollout. This is how Anthropic's case study describes the start of Claude use at Zapier, where Reid Robinson, Lead Product Manager of AI, said many teams loudly asked for access and "were very happy to finally get access to Claude."